While tidying a Helm `values.yaml`, an engineer at a furniture retailer finds the company's outbound proxy listed beside the inventory and order servers that Claude Enterprise reaches through a tunnel. She considers clearing the whole list and starting over.

Only one entry should go. On a running MCP tunnel stack, the forward proxy's entry under `networkPolicy.egress.mcpServers` is temporary. When she finishes the egress policy, the chart's rules for outbound traffic, she removes the forward proxy alone from that list and leaves every other entry in place.

The removal is the middle step of a change that closes the pods' direct route to Anthropic. Before it, she gives `networkPolicy.egress.anthropic` the forward proxy's IP ranges and port. After it, she applies the change. All of this comes after the tunnel client's `doctor` check shows that each pod uses the forward proxy.